A developer at an insurance company built a nightly health check that reads each Slack channel's Claude configuration. After a colleague archived an environment, the check still showed that environment's ID and reported no problem.

This is how the Claude Tag API (beta, Claude Enterprise organizations only) behaves. It checks `model` (the default model for sessions) and `environment_id` (where sessions run) only at the moment they are written. If the model or the environment changes afterward, responses go on returning the stored value.

A successful read therefore doesn't prove that the value would still be accepted. Writing that archived environment's ID today would return `400`, yet reading it shows the old ID. The health check shouldn't treat a returned value as validation, and the developer should update affected channels with the ID of an active environment.